Claude Fable 5.1 is Anthropic's model for complex, open-ended work. J.Crew's product team used it to plan how Style Advisor should reason like a stylist. Style Advisor is the AI stylist that J.Crew launched on JCrew.com on November 12, 2026, and this planning came before the team built a working prototype.